Years of working with code generators have taught Marek never to touch their output, because the next run usually wipes out his changes. Now he has traced a bug in Anthropic's C# SDK (anthropics/anthropic-sdk-csharp) to a generated file and is thinking about wrapping it somewhere else.

He doesn't need the workaround. The repository's CLAUDE.md states that generated files are safe to edit. When the generator produces new output, that output is git-merged with custom changes rather than overwriting them. The guide therefore tells contributors to fix things where they live, which for Marek means editing the generated file itself. If later generator output touches the same code as his fix, the collision is just a merge conflict.